**Q: I've managed endpoints for years. Am I right that Claude Cowork is an ordinary user-space app with no kernel components, so we can push it out with our usual tools?**

Yes, that matches how Anthropic describes it in the CIO FAQ of its Claude for legal adoption roadmap. Claude Cowork is a signed desktop application available for macOS and Windows. It runs as a standard user-space application and requires no kernel-level components. Updates arrive through standard auto-update channels.

For rollout, IT can deploy and manage Claude Cowork through MDM (mobile device management) and standard endpoint management tools.